**Can this machine host a Claude Desktop session over SSH?**

Start with the operating system and processor. A Windows machine qualifies on x64 or arm64 and needs PowerShell. A Linux or macOS machine qualifies on x86_64 or arm64 and needs a POSIX shell. If users want git features, `git` has to be on the machine's path. The machine must also satisfy Claude Code's system requirements. These are the platform, shell, and git conditions for hosting an SSH remote session, in which Claude Desktop runs the Claude Code engine on the host.